Claude Max, Ultra, and Team plans include monthly credits for the Claude API. This sits alongside the general rule that Claude API usage is billed separately from paid Claude plans. The plans remain subscriptions that enhance chat with Claude on the web, desktop, and mobile, while API keys and model access for developers come from the Claude Console, Anthropic's separate developer platform.